**Q: Claude Science under WSL: "daemon already running", port errors, dead link. Fixes?**

For the Linux version under Windows Subsystem for Linux (WSL):

- `daemon already running`: it's already up. Run `claude-science url` and open the fresh link in a Windows browser.
- `port 8765 is already in use`: another program or another Claude Science copy holds the port. Pick a different one, such as `--port 8080`.
- Dead link: run `claude-science status`. If it's running, get a new link with `claude-science url`. It stops when WSL shuts down, for example after `wsl --shutdown`, so restart it in the Ubuntu terminal with `claude-science serve --port 8765 --no-browser`.

The standalone app has closed; access ended on December 16, 2026 (January 8, 2027 for Enterprise), and Claude Science is now in Claude.